A QA tester notices that a file viewer crashes on certain items from Claude chats because the type or the size comes back empty. He asks whether this is a fault in the data. In the Claude Compliance API's chat file metadata, both fields are allowed to be null:

```
mime_type: string or null
size_bytes: number or null
```

Each describes the file's preferred downloadable variant. `mime_type` gives that variant's MIME type, for example 'application/pdf', and it may be null for files that have no downloadable content, such as code-interpreter outputs. `size_bytes` gives the variant's size in bytes only if the size is known. The fix belongs in the viewer, which should handle a null in either field, and he adds test cases for both.